**Campaign and Entry Patterns (Zoom plugin, Virtual Agent web example)**

"Campaign and Entry Patterns" is one of the Virtual Agent web examples in the partner-built Zoom plugin, which lives in the GitHub repository anthropics/knowledge-work-plugins. It ranks two ways of starting a Virtual Agent web integration. The Campaign-First Pattern is labeled as recommended, while the use of an entry ID appears under the name Entry ID Fallback Pattern. A third part of the same example covers refreshing user context at runtime.